**Upload succeeded. Now what do I pass so Claude can actually see the PDF? Rust SDK.**

Refer to the file by its ID. In the Anthropic Rust SDK (in beta), `client.files().upload()` returns a file object whose `id` field identifies what you uploaded. Hand that ID to `DocumentBlockParam::from_file_id()` to get a document block, which is the piece of message content that points at the uploaded file, and use that block in your message:

```rust
let upload = Upload::from_path("report.pdf")
    .await?
    .content_type("application/pdf");
let file = client.files().upload(upload).await?;
let document = DocumentBlockParam::from_file_id(&file.id);
```

The same step applies when the upload came from memory through `Upload::from_bytes()`: keep the returned `file` and build the block from `&file.id`.